A hospital facilities manager will speak in a large hall next week. She needs four related energy-use charts on a single slide, readable from the back rows.

Two tips for the create-viz skill in Anthropic's Data Analyst plugin cover her needs. Specifying "presentation" in the request is the way to get larger fonts and higher contrast. Several charts can also be requested at once, with wording such as "create a 2x2 grid of charts showing...".

She can combine both in one command, followed by her pasted data:

```
/create-viz For a presentation, create a 2x2 grid of charts showing monthly energy use for our four buildings
```

The skill's accuracy rules also call for consistent scales when comparing panels, which applies to her four buildings shown side by side.